The `effort` field in a Claude Code subagent's definition runs that subagent at its own effort level. Subagents are specialized AI assistants with their own context window, system prompt, and tool access, and a custom one is described by fields such as `name`, `description`, and `tools`. Adding `effort` to those fields chooses the level for that subagent, although a per-invocation `effort` parameter or the `CLAUDE_CODE_EFFORT_LEVEL` environment variable overrides it.